During a traffic spike, a homework help app showed students more refusals than usual. The developer had an alert for 429 and 529 errors from the backup model, and it never fired.

That silence is expected with server-side fallback, the Claude API beta (header `server-side-fallback-2026-07-01`) that retries a refused request on another model. If the fallback model is rate limited or overloaded, its 429 or 529 error doesn't reach the caller. The app receives the refusal from the previous model. To catch these turns, the alert should watch for refusals whose `stop_details.recommended_model` names the fallback model.

The ordinary error handler still has work to do. Once the fallback model's attempt has started, a server error is passed back to the caller just as it would be on a direct request. The app needs both paths: one for refusals and one for server errors.